# How to manage tabs with the Claude Messages API browser tools

In the Claude Messages API browser toolset, each tab is identified by a `tab_id`, and the active tab is the one that receives any action that names no tab. The steps below cover the tab tools in a typical order. The tab identifiers in the code are illustrative.

1. **See what is open.** `list_tabs` reports every open tab together with its tab_id, title and URL.
2. **Open another tab.** `new_tab` opens a new, empty tab and returns that tab's tab_id.
3. **Change the active tab.** `switch_tab` requires a `tab_id` string and makes that tab active. Actions without a `tab_id` then apply to it.

   ```json
   { "tab_id": "tab_b" }
   ```

4. **Aim one action at a named tab.** Tools such as `scroll`, `scroll_to` and `get_page_text` accept an optional `tab_id`. Supplying it directs the call at that tab, and leaving it out sends the call to the active tab.
5. **Close a tab.** `close_tab` closes the tab whose `tab_id` it is given.

**Checking which tab is active.** A `browser_state` block carries a `tabs` inventory, and each item in it is a `BrowserStateTabEntry` for one open tab. In an entry, `tab_id` is the identifier assigned by the caller, while `title` and `url` describe the page the tab is currently showing. The `active` field marks the tab that is active after the call, and exactly one entry carries that mark whenever `tabs` is non-empty. Empty strings are allowed for `title` and `url`, and a blank tab legitimately has both empty.